Quoting a wedding menu at one catering company means sending Claude the entire ingredient price table, thousands of rows, even when the client only wants to swap salmon for trout. The developer wants those Claude API requests to shrink.

The rule for trimming input tokens is progressive disclosure: put into the request what the task needs, and let the model fetch the rest. For a large table, that means the Files API plus code execution. The file is mounted, the model computes in the sandbox, and only the answer enters context.

Each technique under this rule has a case for skipping it. With nothing to extract or compute, the sandbox round-trip only adds tokens, and container time bills hourly beyond a free allowance. Likewise, tool search with `defer_loading` pays once tool schemas pass roughly 10K tokens; below that, the search step is overhead.